An operations chief at a growing company has a queue of unanswered customers, and the proposal on his desk is to hire more staff again. He wonders whether anyone with large-scale experience argues for another approach.

The founders of Kodif, a customer support automation platform, do. They drew on their experience building Uber's customer service automation platform, which saved Uber an estimated $5-6 billion annually, according to Anthropic's Kodif case study. They recognized that companies saw support mainly as a cost burden, and they saw an opportunity to use AI to turn it from a necessary expense into a strategic asset.

Co-founder and CEO Chyngyz Dzhumanazarov put it this way: "Most companies consider customer support a necessary evil and try to solve challenges by throwing more people at the problem rather than investing in technology." Kodif's own technology is AI agents powered by Claude in Amazon Bedrock.